A name such as `.profile` or `-report.pdf` should be refused by a script that saves Compliance API file downloads for Claude Enterprise, since a leading dot or hyphen fails the check. Two more rules apply before the name becomes a path: drop everything except the base name, and permit only characters your filesystem handles safely. These checks hold whether the script decoded `filename*` from `Content-Disposition` or read the `filename` field from chat messages or Get file metadata.